`limit` is an optional query parameter of List Bundle Domains, the beta Claude API endpoint that lists the hosts a Claude Tag Bundle allows or blocks. It is a number that sets how many items come back per page. Valid values run from 1 to 100, and the default is 20. This request asks for 50 items per page:

```
GET /v1/organizations/claude_tag/bundles/{bundle_id}/domains?limit=50
```